**Q: I've got scanned pages, some slide decks and photos of food packaging. Can Claude read those through the API, and where are the examples?**

A: Claude's vision capability handles these inputs, and the Claude Cookbook has 2024 recipes for each, written by Alex Albert. Three date from March 2024. "Getting started - how to pass images into Claude" teaches passing images to the Claude API. "How to transcribe documents with Claude" extracts and structures text from images and PDFs. "Working with charts, graphs, and slide decks" extracts insights from those materials.

For the packaging photos, look at "Using vision with tools" from May 2024. It combines vision with tools to extract structured data from images such as nutrition labels.